**`alwaysStartWithDefaultModel` in Claude Desktop on third-party (3P)**

`alwaysStartWithDefaultModel`, when set to `true`, makes every new chat, task, and Code session begin on the default model at its starting effort level, not on whatever the user chose last. Users can still switch. Picking another model, or another effort level for the default model, affects only the conversation or session in which the user made the choice.

```json
{
  "alwaysStartWithDefaultModel": true
}
```